A remote backend is where state for the Anthropic Terraform provider belongs. The backend should be encrypted, versioned, access-logged and access-controlled, and it should support locking. Only the pipeline that applies the configuration should be able to read it. Example setups are S3 with a KMS key and least-privilege IAM, GCS with a customer-managed key, and HCP Terraform.